Early start is the tool runner behavior, in Anthropic's Python and TypeScript SDKs, that lets a call to the beta browser toolset begin before Claude's response has finished. The tool runner is the SDK helper that runs the agentic loop. Anthropic's example of a custom browser driver enables early start with two arguments, one for streaming and one for eager tool execution:

```python
runner = client.beta.messages.tool_runner(
    model="claude-opus-5-6",
    max_tokens=1024,
    tools=[browser],
    messages=[{"role": "user", "content": "Open example.com"}],
    stream=True,
    run_tools_eagerly=True,
)
```

TypeScript spells the pair `stream: true, runToolsEagerly: true`.